**I'm new to Azure. If the Claude Office add-in talks to Foundry without an API key, what decides whether a person is allowed in?**

Azure decides, using a token and a role. In keyless Foundry mode (`gateway_auth_source=entra` with `azure_resource_name` in the manifest), the add-in acquires an Entra access token whose audience, meaning the service it is issued for, is `cognitiveservices.azure.com`. It sends that token as `Authorization: Bearer` on every Foundry call and re-acquires it before expiry. Azure validates the token and then checks that the user holds the **Cognitive Services User** role on the Foundry resource. No key is stored anywhere in this arrangement.